An airline-catering planner reaches Claude through cloud platforms from two services, and both hand their clients a bundle of login settings, including ones meant for a different setup. After an SDK upgrade the Python service runs on quietly, while the TypeScript one throws.

Platform clients have their own credential rules, and these differ by language. In the Python SDK v2, `AnthropicAWS` accepts `auth_token` next to `api_key` without an error and sends the key. A developer expecting the token to be used gets no exception as a hint.

The TypeScript v1 packages are stricter. The AWS, Bedrock, and Foundry clients and `AnthropicVertex` throw an `AnthropicError` for any credential option they don't authenticate with, as `AnthropicGoogleCloud` already did. The TypeScript service should pass each client only its own platform's credentials. The doc comment on each platform client's constructor lists the options it rejects.